**Tracking one pool of usage across Claude and Claude Code**

Time spent researching in the Claude apps and time spent coding in Claude Code both reduce the same usage limits for an individual Pro, Max, or Ultra subscriber, since the two tools have no separate allowances. Subscribers get a warning message when any of those limits is getting close. To check how much of the plan allocation is left from inside Claude Code, the command to run is `/status`.